**Detecting that a safety classifier stopped Claude Opus 5.6**

An application on the Claude API learns about a classifier stop by reading the response, because a stopped Claude Opus 5.6 request still comes back as a normal one. The signal is a `stop_reason` of `"refusal"`. To see which area was involved, read the category when the refusal has one. C# and Go code finds it at `StopDetails.Category`, Java and PHP code at `stopDetails.category`, and the API field itself is `stop_details.category`.